**`enabled`, `model`, `environment_id`, `guest_policy`: four separate lookups**

`enabled`, `model`, `environment_id` and `guest_policy` are each resolved on their own in the Claude Tag API (beta, Claude Enterprise organizations only). For every one, the nearest level that sets it supplies the value: channel, then workspace, then Slack defaults. In a workspace that stores `enabled` as `false` plus a model, a channel storing only the following has Claude on and uses the workspace's model:

```json
{"settings": {"enabled": true}}
```